**Reviewing a teammate's Java PR: everything uses `.builder()` until one line calls `ContentBlockParam.ofText(...)`. Should I flag that as inconsistent?**

Leave it, because that call is the correct form. `ContentBlockParam` is a union in the Anthropic Java SDK, and a union is created by calling one of its static methods, of which `ofText()` is an example. Your teammate had no builder to use: unions come with neither a builder nor a `toBuilder()` method.

The builder style that you see elsewhere applies to most request and response classes, such as `MessageCreateParams`, but not to all of them. Enum-like classes such as `Model` are the other exception, and they use constants or `of()`.